**Question:** I do a lot of literature reading and someone mentioned there's a Wiley add-on for Claude. Is that a real thing, and what is it for?

**Answer:** Yes. It is called Wiley Scholar Gateway, and it appears as a plugin in the Claude marketplace on claude.com. Its listing describes it as the "Scholar Gateway MCP server by Wiley for accessing academic research and publications." So the server comes from Wiley, it is delivered as an MCP server, and its stated purpose is access to academic research and publications. The marketplace page carries an "Add to Claude" link, which opens in a new tab.